**Broken bullet lists in messages sent through a tool**

An agent posts a message through a tool, and a code snippet in it looks cut off from the bullet that introduced it. On Claude Opus 5.6 the likely cause is missing indentation: when a bullet closes with a quote or code block, the model can leave that block unindented, and the list splits. Tool-written messages were the most common setting for this in Anthropic's testing. The same testing found that lists no longer split once the system prompt carried this indentation instruction:

```text
When a quote or code block belongs to a bullet, indent it under that bullet so the list stays one list.
```